Where you go to add a Google Cloud KMS key as a customer-managed encryption key (CMEK) depends on your Claude product. An Owner or Primary Owner on Claude Enterprise opens claude.ai, goes to **Organization settings** and opens the Data and privacy page. An Organization Admin on Claude Platform opens the Data retention page in the Claude Console instead, choosing **Organization** in the top dropdown menu if the section is absent. On both pages, the section to look for is **Encryption keys**.